**Q: We run a mix of Macs, Windows PCs and a few Linux machines. How does IT centrally manage the Claude Desktop app on each?**

Each platform has its own mechanism:

- **macOS**: MDM, through the `com.anthropic.claudefordesktop` preference domain, with a tool such as Jamf or Kandji.
- **Windows**: group policy, through the registry at `SOFTWARE\Policies\Claude`.
- **Linux**: a policy file owned by root, at `/etc/claude-desktop/managed-settings.json`.

Among the available policies is one that turns the Claude Code feature, the app's Code tab, on or off. On your Macs and Windows PCs, policies can control the app's auto-updates as well.